A developer wants one reusable prompt that works for an office move this week and a pricing change next week, without rewriting the text each time. He needs to see how such a prompt file leaves room for a changing topic.

The `strategic-brief` command in the chief of staff agent example of Anthropic's claude-cookbooks repository shows the pattern. It is a Markdown file that opens with YAML frontmatter, a metadata block between two `---` lines, holding a `name` field and a `description` field. The prompt body follows:

```markdown
---
name: strategic-brief
description: Generate a comprehensive strategic brief by coordinating analysis from both financial and talent perspectives
---

Create a strategic brief on: $ARGUMENTS
```

The `$ARGUMENTS` placeholder in the first line of the body stands for the topic of the brief. Because the subject is not written into the file, the same instructions serve any topic.